`zoom-apps-sdk`, a reference skill in the partner-built Zoom plugin of Anthropic's knowledge-work-plugins repository, declares a list of trigger phrases in its frontmatter. Some name the kind of app, such as "zoom app" and "in-meeting app". Others name features: "layers api", "immersive mode", "camera mode", "collaborate mode", "in-client oauth" and "zoom mail". The list also includes "domain allowlist", the symptom "blank panel", and the code identifiers "runningContext" and "zoomSdk". For authentication flows, the skill sends readers to a separate skill, `zoom-oauth`.